No MCP connector is required for Google Drive or Slack in Tribe AI's Brand Voice plugin for Claude Cowork, because both are native Claude integrations. For broader discovery, the plugin relies on a single API that, by its README's count, searches 8+ platforms through connected sources. That federated discovery engine is Notion AI Search.